A solar-panel sizing tool marks a calculation as failed whenever Claude's script shows no printed output. Its Go developer notices that this test also rejects encrypted results, without looking at how the script exited.

Missing stdout is expected there. In the Anthropic Go SDK, a `CodeExecutionToolResultBlock`, which can appear when another tool lists code execution in its `AllowedCallers`, has no `Content.Stdout` when encrypted. `Content.Stderr` and `Content.ReturnCode` remain, as on a `BashCodeExecutionToolResultBlock`, and unencrypted results include stdout too. The tool should branch on the content type and use the exit code:

```go
switch b.Content.Type {
case "code_execution_result":
    fmt.Println("stdout:", b.Content.Stdout, "exit:", b.Content.ReturnCode)
case "encrypted_code_execution_result":
    fmt.Println("exit:", b.Content.ReturnCode, "stderr:", b.Content.Stderr)
default:
    fmt.Println("error:", b.Content.ErrorCode)
}
```